**Planning ahead: our client apps run on other machines and call port 8400 on the Docker host directly. Will that survive upgrading self-hosted Claude Managed Agents from 0.14.0?**

Direct remote connections won't. On Docker Compose, releases after 0.14.0 have port 8400 listen only on `127.0.0.1`, the loopback address, so only callers on the Docker host itself can reach it.

To serve clients on other machines, put a TLS proxy on the Docker host and have your apps connect through it. This applies to any Compose deployment that upgrades from 0.14.0 or earlier. If every client already runs on the Docker host and connects over `127.0.0.1`, the port remains reachable to it.